Buried in a plant-care app is a helper function that builds model names by gluing pieces together: `us.` or `global.` at the front, then `anthropic.`, then a date and version at the end. It was written for Amazon Bedrock's `bedrock-runtime` integration. Now the app's watering-tip feature, which uses Claude Haiku 4.5, is moving to Claude Platform on AWS, the Claude API that Anthropic operates through AWS.

The helper can be deleted, because Claude Platform on AWS uses unprefixed model IDs. The same model is written three ways:

- Claude Platform on AWS: `claude-haiku-4-5`
- Bedrock `bedrock-mantle`: `anthropic.claude-haiku-4-5`
- Bedrock `bedrock-runtime`: `anthropic.claude-haiku-4-5-20251001-v1:0`, with a `us.` or `global.` inference profile prefix

After the move, the app passes `model="claude-haiku-4-5"` directly. Any service that stays on Bedrock keeps the ID form of its own integration.